Auto, the model router in unified Claude (beta for Enterprise plan organizations), carries no added charge for the router itself. Chats on Auto are billed at the normal price of the model Auto picks, whether Haiku 5.5, Sonnet 5.5, or Opus 5.5. Cost goes up when Auto picks a larger model than the member would normally use and goes down when it picks a smaller one.